Teams that already run HashiCorp Vault, Azure Key Vault, AWS Secrets Manager, or Google Cloud Secret Manager can have the credentials for their agents live there. When Claude Managed Agents is self-hosted, the server is able to store its vault credentials in any of those four products. This is the server's secret manager support, one of the choices for where agent credentials are held.